The platform guide "Optimizing for cost and intelligence" and the cookbook "Cost optimization on the Claude API" are the two Anthropic publications behind the measured results in `/claude-api cost-optimize`. The cookbook is a runnable, end-to-end worked example of the workflow, found at `https://platform.claude.com/cookbook/cost-optimization-cost-optimization`. Results from both are directional rather than guaranteed, and a project's own validation runs are what make a number true for that project.